Sofia copied only the notebook file for the Claude Cookbook's "Latency Optimization on the Claude API" to her desktop, launched it there, and found that it couldn't locate its data or helper code.

The notebook has to be started from its own folder in the cookbooks repo, `latency_optimization/`, because it reads three directories by relative path. `assets/` holds the mock data, `results/` holds the logged runs, and `desk_agent/` holds the tasks, simulated tools, and graders. The folder also contains `latency_stats.py`, which supplies statistics, tables, and charts. Sofia should get the whole folder, then create a `.env` file in that same directory with her key:

```
ANTHROPIC_API_KEY=your-anthropic-api-key
```

After that she installs and imports the dependencies and runs the Python notebook from there.